**Q: Colleague insists that matching `tenant` is mandatory on Claude Managed Agents grants. I say `iss` covers it. Who wins?**

You are closer. On a workload authorization grant (beta, by request), the JWT that identifies an agent to your token endpoint, the required issuer check is that `iss` exactly matches a customer issuer URL you stored. Claude Managed Agents uses a unique issuer URL for each customer, so that match identifies the customer.

Your colleague still has a point, because requiring `tenant` to match the customer is an extra check worth considering. Some other issuers serve many customers under one URL and tell them apart by `tenant`. It supplements the exact `iss` match and never replaces it.